The credential variable and base URL of a timing run determine which credential and which endpoint a billed Claude API latency benchmark uses. When the benchmark is launched from Claude Code, these values need checking, because the shell may hold Claude Code's own credential and base URL. The application's config or code is the reference to check them against. In the `/claude-api latency-optimize` workflow, both are stated to the user before the run starts.